`Git/bin/bash.exe` is the executable that the Ralph Loop plugin's README says to use when pointing the plugin's Stop hook at Git Bash on Windows. It is the wrapper that has the proper PATH. The README warns against `Git/usr/bin/bash.exe`, which is raw MinGW bash without utilities in PATH. The choice is made in the `command` entry of the cached `hooks/hooks.json` for this Claude Code plugin.